**Which download policy wins: MDM or the console**

An MDM profile's download restriction for Claude Desktop on 3P beats the Admin Console only when it appears alone or next to app-behavior keys. Otherwise the console or a bootstrap server takes precedence even if it leaves the setting out. Two deployment steps matter as well. Devices should all be updated beforehand, as older versions can lose settings. The setting should also sit with the connection keys if MDM sets those, since machine policy hides per-user policy on macOS and Windows. These rules apply to `remoteFileDownloads`, which limits downloads from SSH hosts and WSL in Code.